**Q: I sell on Etsy and came across something called Keyword Research for Etsy in the Claude marketplace. What is it supposed to do for me?**

Keyword Research for Etsy is a plugin in the Claude marketplace for researching Etsy keywords, tags and niches. Its listing describes four jobs. The plugin finds phrases for your product. It compares the estimated searches for phrases with the listings that compete for them, and puts both on one map. It shows what top listings use. Finally, it saves the good phrases to your own keyword list. The search figures are described as estimated searches, so treat them as estimates when you weigh one phrase against another.